The `view` command of the Claude API memory tool covers two jobs, and `path` determines which one applies. Given a directory, it requests a listing:

```json
{"command": "view", "path": "/memories"}
```

Given a file, it requests that file's contents:

```json
{"command": "view", "path": "/memories/customer_service_guidelines.xml"}
```

Claude 4 and later models send either form as the `input` of a `tool_use` block, and the developer's application supplies the answer from its own storage.